An interior-design mood-board tool stores its key in Azure. Its developer remembers tagging that key months ago, but a newer version has been created since, and the Claude Console now answers **Verify** with **Connection failed**.

For a customer-managed encryption key (CMEK) in Azure Key Vault, the organization tag has to be on the key's current version, so he inspects that version and adds the tag there. The kind of key matters too: it must be a supported type, and an AES key must be at least 256 bits long. These two faults have different remedies. A wrong or missing tag is corrected on the current version. For an unsupported type or a shorter AES key, he would create a key of a supported type and add that key instead.